Suppose an organization has fast mode enabled and routes Claude Code through an LLM gateway, yet `/fast` answers "Fast mode is currently unavailable". Either the gateway-issued key in `ANTHROPIC_API_KEY`, used with `ANTHROPIC_BASE_URL` set to the gateway, lacks the format of an Anthropic API key, or `CLAUDE_CODE_DISABLE_NONESSENTIAL_TRAFFIC` is set. In each case the availability check is never sent and no earlier success is cached. One variable fixes both, though it affects only the client's own check and can't override an API rejection:

```bash
export CLAUDE_CODE_SKIP_FAST_MODE_NETWORK_ERRORS=1
```